**The least code for a conversation that keeps going**

A trip-planning assistant wants users to stay in one chat for a long time and is content for old turns to become a summary. In the Anthropic Python SDK, each turn goes through `client.beta.messages.create` with `betas=["compact-2026-01-12"]`, and `context_management["edits"]` contains `{"type": "compact_20260112", "trigger": {"type": "input_tokens", "value": 100000}}`. After the call, the app stores `{"role": "assistant", "content": response.content}`, which automatically includes the `compaction` block (the summary) whenever one appears. This is the summary-only use of threshold compaction, a beta feature on select models.